**Q: We have a Console organization, and I see a spend limit in the Anthropic PHP SDK's results that none of us created. What is it, and can I edit it?**

It may be your usage-tier spend cap, which is read-only. Version 0.59.0 of the Anthropic PHP SDK, released on 2026-10-15, began returning a Console organization's usage-tier spend cap as a read-only spend limit. Code that updates spend limits should leave that entry alone.

A related addition came in version 1.0.0 (2026-10-21), which added the `usage_tier` scope type to listing spend limits.